**Briefing: When tres-cost-basis Applies and How It Routes Requests**

*What it is.* The anthropics/claude-plugins-community repository on GitHub contains the TRES Finance plugin for Claude Code, and tres-cost-basis is one of that plugin's skills. It handles cost basis work in TRES Finance end to end, including calculation, strategy configuration, reevaluations and review of financial issues.

*When it should trigger.* The skill is meant for questions about how a user's crypto assets are costed. That covers cost basis itself, realized and unrealized gains and losses, COGS, inventory lots and tax lots. Reevaluation, impairment, fiat value overrides and spec-ID rules are on the list too, along with financial issues such as a negative balance or missing fiat. Phrases such as "calculate cost basis" and "change strategy to LIFO" are given as examples.

*Broad requests.* Many users open with something general, such as "help me with cost basis". Claude is then told to authenticate, check the strategy and run the calculation, in that order, and to show results afterward.

*Narrow requests.* A specific request leads to the matching operation. When someone asks whether cost basis is running, is done or when it last ran, Claude uses the GraphQL query `costBasisGetStatus`. The response holds `status`, `firstStartedAt`, `lastFinishedAt` and `updatedAt`. The `status` field reads `DONE`, `IN_PROGRESS` or `ITEM_NOT_FOUND`, and the third value means that the organization has never calculated cost basis.